**I lose whole afternoons hunting for the right icons and layouts when I make figures for talks and papers. Does Claude have anything for that?**

The BioRender connector addresses that search step. It is one of the scientific research and discovery connectors in Claude for Life Sciences, and it lets Claude look through BioRender's extensive collection of scientific figure templates and icons for content relevant to your topic. You can describe what you need in natural language and have Claude find matching templates and icons. The purpose is to help you create figures faster.